Computer use in Claude Duet for Mac lets Claude see, click, and type in apps that the user allows. Approval is given per app, not per step, and Claude can see the whole screen when it has full control. The feature is in beta and off by default. To enable it, turn it on in Settings > This Mac and allow Accessibility and Screen Recording in System Settings. On Team and Enterprise plans, an Owner must turn on computer use for the organization first. Claude can make mistakes, and some actions can't be undone.